**Q:** Slightly nervous question. If a dynamic workflow makes up its own helper agents, can they pick another model or slip past the permission policies on my tools?

**A:** No on both counts. In Claude Managed Agents (beta), an agent that a dynamic workflow defines gets its system prompt from the workflow and runs on the session agent's model, meaning the model of the agent the session was created for. It gets the session agent's `tools`, `mcp_servers` and skills, and its tools keep their permission policies. One caution: it receives all of those tools, servers and skills today, but the API doesn't promise that, so don't treat the full set as guaranteed. For a worker with a different configuration, list an agent in `workflows.predefined_agents`, where it runs with its own.